**Showing Claude the five closest past tickets**

When a prompt-only classifier on Claude Haiku 5.5 mixes up neighboring categories, examples from the training data can supply the missing context. The approach starts by embedding the training set, 68 insurance support tickets, using an embedding model from VoyageAI. Each incoming ticket is then compared with them by cosine similarity, and the 5 nearest matches are placed in the prompt to guide Claude's choice. The Claude Cookbook guide "Classification with Claude" uses this method, known as retrieval-augmented generation, or RAG.